Learning Commons is a curriculum source that educators can connect to within Claude for Teachers, Anthropic's free offering for US K-12 educators and districts. Once connected, it gives Claude access to academic standards across all 50 states and grounds lesson plans in evidence-based curricula. It is among the curriculum connectors listed in the free plan for verified teachers.